Reading a teammate's stylesheet for an in-chat expense form, an accountant-turned-developer has two questions. Where do color variables that the file never defines come from, and why does a hex code follow each one?

```css
--ink:  var(--color-text-primary,   #0f1111);
```

The form is an MCP-app widget, and the pattern comes from Anthropic's `build-mcp-app` skill in the `mcp-server-dev` plugin. The variables are host tokens. A function from the ext-apps library (`@modelcontextprotocol/ext-apps`), `applyHostStyleVariables`, writes the host's `--color-*`, `--font-*` and `--border-radius-*` tokens onto `:root`. The widget passes it the variables found in the host context, `ctx`:

```js
const { App, applyHostStyleVariables } = globalThis.ExtApps;

if (ctx?.styles?.variables) applyHostStyleVariables(ctx.styles.variables);
```

The hex value inside `var()` is a fallback. On a host that doesn't supply `--color-text-primary`, the text color variable takes `#0f1111`.